An event planner's assistant, built on Claude by a contractor named Owen, can draft guest lists and can also place orders through a caterer's outside service. Owen can't decide which of these actions deserve their own special handling.

Anthropic's article on agent harness design (April 2, 2026) offers a way to sort them. It says actions that require a security boundary are natural candidates for dedicated tools, meaning tools defined for one action with typed arguments that the harness, the software around the model, can intercept. Reversibility is often a good criterion, the article says: hard-to-reverse actions such as external API calls can be gated by user confirmation.

A draft list is easy to redo, while an order sent to the caterer's API is hard to take back. Owen can make ordering a dedicated tool that waits for the planner to confirm.